**Other failures on the `API:` line of `doctor`**

The `API:` line of `claude self-hosted-agent-proxy doctor` can fail with a message that concerns neither the Agent Proxy key nor a disallowed address. For Claude Code's self-hosted Agent Proxy, handle that case in this order:

1. Check that the proxy's machine reaches the Anthropic API.
2. Wait, then run `doctor` again.
3. If the line still fails, contact your Anthropic account team.